An icon and album-art library uses Claude to write search keywords for square artwork at three sizes: 200x200, 1000x1000 and 1092x1092 px. The team is moving from Claude Haiku 4.5 to Claude Opus 5.6, and a developer is about to rebuild the token estimates for every asset.

The rebuild is unnecessary for these sizes. Claude has two resolution tiers: standard (Claude Haiku 4.5 and every other model outside the Claude 4.7 and later group) and high-resolution (Claude 4.7 and later, including Claude Opus 5.6). All three sizes fit inside both tiers' limits, so neither tier resizes them. Counted in visual tokens, which are 28×28-pixel patches, they come to 64, 1,296 and 1,521 respectively on either model.

The bill still changes, since the per-token price differs: $1 USD per million input tokens on Claude Haiku 4.5 and $4 USD on Claude Opus 5.6.